**Searching memories for a keyword finds nothing**

*I'm new to this. I loop over the memories in my Claude Managed Agents store with `memories.list` and look for "refund" in the text. I know it's in there, but the items don't seem to carry any text.*

By default they don't. `client.beta.memory_stores.memories.list` uses `view="basic"`, which returns metadata only. Ask for `view="full"` and `content` is included in the listed items. Here it is in Python:

```python
for m in client.beta.memory_stores.memories.list(store.id, path_prefix="/", view="full"):
    if m.type == "memory" and "refund" in m.content:
        print(m.path)
```

The `type` check skips `memory_prefix` entries, which are directory-like nodes holding just a `path`. Memory stores are in public beta, and the SDK sets the `agent-memory-2026-07-22` header automatically on these calls.